**`output_config.effort 'xhigh' is not supported when thinking is disabled`: cause and way out**

Some Claude models limit effort while thinking is off, and this 400 `invalid_request_error` is how the Claude API reports the limit:

```text
output_config.effort 'xhigh' is not supported when thinking is disabled on this model. Use effort 'high' or below, or enable thinking.
```

It is caused by pairing `xhigh` or `max` effort with a thinking type of `"disabled"` or `"between_tools"`. To keep the higher effort, omit `thinking` or send `thinking: {"type": "adaptive"}`. Avoid `"enabled"`, since these models reject it.